**One response, two calls, only one of them mine. What goes in the next request?**

*Claude API. I got a `tool_use` block for my own tool and a `server_tool_use` block with nothing after it. Do I answer both? Drop the server tool from the list?*

Answer only yours, and drop nothing. A `server_tool_use` block with no result block marks a server tool call that is not complete, and its result comes in a later response. Keep the `tools` array the same, and send a user message that contains only the `tool_result` blocks for your client tools:

```json
{
  "role": "user",
  "content": [
    { "type": "tool_result", "tool_use_id": "toolu_01A09q90qw90lq917835lq9", "content": "15 degrees" }
  ]
}
```

Add no text after the results. Text ends the turn early, and for a server tool that Claude called directly, the request then fails with a 400 error.